**`mint-key` syntax? Want a second key for an environment that already exists, self-hosted Claude Managed Agents on Kubernetes.**

Pipe the server API key into the admin CLI from the release archive, and pass the environment's ID as `-env`:

```bash
echo "$ANTHROPIC_API_KEY" | ./cma-server-admin mint-key \
  -base-url http://127.0.0.1:8400 -env env_01595EKxaaTTGwwY3kyXdtbs -key-file -
```

Here `ANTHROPIC_API_KEY` must hold the server API key, and you substitute your own environment ID. The command prints the new key, and it writes the key's ID and expiry to standard error.

The address `http://127.0.0.1:8400` depends on a port-forward to the server, so keep one running in another terminal. If you reach the server at a different address, give that address to `-base-url` and skip the port-forward.